Which Reply.io data does Claude work with once an account is connected? It is the same data that the signed-in user can already access. The listing puts it this way: "Sign in with your Reply account, and Claude works with the same data you already have access to." This sign-in arrangement belongs to Reply.io MCP for Claude (Reply MCP), a plugin in the Claude marketplace.